The brand-voice-enforcement skill, from Tribe AI's Brand Voice plugin for Claude Cowork, warns about how to find the local guidelines file `.claude/brand-voice-guidelines.md`. Claude is told to resolve that path relative to the user's working folder and not to use a relative path from the agent's current working directory. The skill gives the reason: in Cowork the agent runs from a plugin cache directory rather than from the user's project. When no working folder is set, this lookup step is skipped.